`issuer_url` in Claude Platform's Workload Identity Federation is not always fetched. With the `explicit_url` or `inline` JSON Web Key Set (JWKS) mode, or with `discovery` mode when `jwks.discovery_base` is set, Anthropic only compares the value as a string against the `iss` claim of the incoming JWT. The URL constraints (`https`, port `443`, public DNS hostname) apply solely to URLs that Anthropic connects to, so in those configurations `issuer_url` may reference an internal hostname or a non-standard port.